**Part 0 of the legal-builder-hub cold-start interview**

The `legal-builder-hub` plugin, in the GitHub repository anthropics/claude-for-legal, helps users discover and install community legal skills. Its setup skill, `cold-start-interview`, opens by offering to find and install skills that other lawyers have built and shared, and asks what kind of lawyer the user is so that it can recommend a starting pack. Before the practice profile comes Part 0, which has two questions: who is using the plugin, and which connectors are connected. The skill says that these questions shape how the plugin works, not what it can do.

The first question offers three roles:

1. **Lawyer or legal professional**: an attorney, a paralegal, or legal ops staff working under attorney oversight.
2. **Non-lawyer with attorney access**: a founder, business lead, contracts manager, or someone in HR or procurement who can consult an in-house or outside attorney.
3. **Non-lawyer without regular attorney access**: a person handling the matter alone.

The answer becomes the Role signal, which is carried across every plugin the user installs. The skill records both Part 0 answers in the plugin config, under the headings `## Who's using this` and `## Available integrations`. Plugins installed afterward read the role from that config instead of asking again. Skills that have a non-lawyer mode take the role from there, and the `recommend` and `qa` outputs are structured for non-lawyer readers when that is appropriate.

The second question fills the integrations section. The skill instructs Claude to test connectors rather than trust their configuration, and to mark one with ✓ only after an MCP tool call to it has succeeded.